`limit` is an optional numeric query parameter (format int32) of the Claude API's List Tunnel Certificates endpoint, `GET /v1/tunnels/{tunnel_id}/certificates`. It sets the maximum number of certificates returned per page. The default is 20 and the highest allowed value is 1000. The endpoint is part of the Tunnels API, which is in research preview, requires the `anthropic-beta: mcp-tunnels-2026-06-22` header and may change without a deprecation period.